An on-call developer for an online workshop platform has three Android reports open. One user can't get into a session at all, another sees audio and video status frozen, and a third says things became erratic after the latest update.

The fast decision tree in the Video SDK Android runbook maps each symptom to a cause. The runbook is part of the partner-built Zoom plugin in Anthropic's `anthropics/knowledge-work-plugins` repository.

A join that fails immediately points to an invalid or expired token, or to a session field mismatch; the session fields are `sessionName`, `userName` and role type. Stuck media state points to a listener binding/order issue, or to a permission or device problem. Inconsistent behavior after an update points to a version mismatch between the wrapper and the native SDK.

She can check the token and fields for the first report, listeners, permissions and devices for the second, and versions for the third.